**Q: I use Claude Code with Git Bash, and I wanted it to send some Japanese text with curl. It came back with `curl in Git Bash can garble the non-ASCII characters`. Do I have to give up on curl?**

No, you can keep using `curl`. The warning is about non-ASCII characters, meaning anything outside basic ASCII such as Japanese text or accented letters, which `curl` in Git Bash can corrupt. The fix is to change how the text reaches the command: ask Claude to pipe the non-ASCII text into `curl` with `echo`. A request such as "pipe the Japanese text into curl with echo" is enough to describe the change.